**My travel app has an assistant that's *supposed* to answer only questions about a customer's own bookings. People mostly use it that way, so does Claude Platform count it as limited?**

Intended or typical use doesn't settle it. A non-promptable offering limits the instructions sent to Claude, the output that comes back, or both, and your product has to enforce that limit with guardrails. Ask whether end customers (your own customers) can instruct Claude in their own words, and whether they can get back whatever they request. A "no" to either counts only when it's enforced.

Your users type freely, so the output limit is the one your guardrails must hold. If you're unsure, contact your Anthropic account team before going live, and treat the assistant as promptable until they answer. The classification matters when you offer Enterprise Frontier Safeguards or, on certain models, zero data retention.